### Cheat sheet request: profile commands

*"Putting together a sticky note for the `ant` CLI (Claude API). Which commands deal with profiles themselves, as opposed to signing in?"*

A profile is the named slot where `ant` stores a sign-in along with its organization and workspace. These three `ant profile` commands read or edit that state directly:

```bash
ant profile list
ant profile get --profile other-ws
ant profile set workspace_id wrkspc_01... --profile other-ws
```

The first shows your profiles, the second inspects the one called `other-ws`, and the third writes a new workspace ID into its config. Add a footnote under the third: the token `other-ws` already holds doesn't change. Run `ant auth login` under that profile afterward so that its token matches the new workspace.